A dependency map can be wrong in two ways: it can lack an edge that exists, or contain one that does not. Catching both requires evidence rather than an overall judgment, so each reviewer reports a file's direct in-repo dependencies as rows citing file and line, and those rows are compared with the map both ways. A mismatch counts only once the cited line confirms it. The Claude Code Migration Kit sets this procedure in `prompts/01-dependency-map.md`.